A two-person team building a clinic scheduling app wants AI help connecting to outside services. One partner likes to think through designs on her phone during her commute, while the other wants help inside the repository itself.

Anthropic's October 27, 2025 article "How to integrate APIs seamlessly" describes two ways to work with Claude on integrations, one for each of them. Claude.ai is a free web interface, accessible from any browser, desktop or mobile device. There she can paste API specifications, explore authentication flows and receive guidance with specific failure scenarios to prevent. Claude Code is an agentic terminal tool that integrates into the development environment. The article says it autonomously analyzes entire codebases, generates clients with comprehensive error handling, and implements authentication flows that match the project's existing patterns.